Mei designs interactive museum exhibits and builds her logic in Unreal's Blueprint path, while her teammate Daniel writes C++. Daniel has found a Zoom call he can use from code, and Mei wonders whether she can plan her part of the exhibit around the same call.

She should check first. The partner-built Zoom plugin for Claude includes an Unreal "Versioning and Compatibility" reference for the Zoom Meeting SDK, and it advises confirming that a wrapper API is available in both the C++ path and the Blueprint path. The wrapper is the Unreal package through which a project uses the Meeting SDK.

Under that advice, finding an API on one path completes only half of the check. Mei and Daniel list each wrapper API the exhibit needs, look for it in C++, look for it again in Blueprint, and mark both results before they divide the work.